Before drafting an acceptance checklist for her team's issue tracker, a QA lead looks for an example list of feature areas to walk through. One is in `prompts/canopy/BUILD_PLAN.md`, the specification for the JIRA-like Canopy app in the archived repository anthropics/riv2025-long-horizon-coding-agent-demo, built for the AWS re:Invent 2025 demo.

Scenarios 3 to 12 of its final integration test each take one area:

- 3: Kanban board drag and drop
- 4: epic and child issue management
- 5: search and filter functionality
- 6: sub-task workflow
- 7: board column customization
- 8: comments and activity log
- 9: reports and dashboard
- 10: keyboard navigation
- 11: data export and import
- 12: theme and preference persistence

Scenarios 1 and 2 cover a first-time user creating a project and issue, and the sprint planning workflow.